`{workspace}` is the segment to get right in the Console link for a Claude Managed Agents session, `https://platform.claude.com/workspaces/{workspace}/agents/sessions/{session.id}`. The link shows the session live, an alternative during development to parsing the event stream. The value `default` is valid only when the API key belongs to the organization's Default workspace. Any other workspace needs its ID, which the session response omits; copy it from the Console URL bar or store it in configuration. In TypeScript:

```ts
console.log(
  `https://platform.claude.com/workspaces/${workspace}/agents/sessions/${session.id}`,
);
```